`meeting.participant_joined` is the Zoom webhook event that fires when a user joins a meeting. The event reference in the partner-built Zoom plugin for Claude lists its key payload fields as `participant.user_id`, `participant.user_name` and `participant.join_time`. Its counterpart, `meeting.participant_left`, fires when a user leaves, and the reference lists two key fields for it: `participant.user_id` and `participant.leave_time`. The plugin's guide uses the first event to track attendance and the second to log departure time.